**`self` in a roster of agents**

`self` is the entry type that puts an agent on its own `predefined_agents` list in Claude Managed Agents (beta). Written as `{"type": "self"}`, it allows copies of the agent to take on work. These copies follow the session: when it was created with agent configuration overrides, they receive those overrides exactly as the session's agent does. Agents on the list that are referenced by ID get no overrides. The entry is used within the `multiagent_20261001` type, which Amazon Bedrock does not have.